Creating a new workspace is unavoidable in one case for a company that wants to offer Enterprise Frontier Safeguards (EFS) on Claude Platform: when the existing workspace runs on Legacy zero data retention, or Legacy ZDR, which doesn't allow EFS to be turned on. If the workspace is instead linked to a single customer, separate rules for linked workspaces apply. Outside those two cases, the standard steps enable EFS in any existing workspace other than the Default Workspace.